A home-renovation planner forgets everything between chats. On Monday a user settles on oak flooring and a paint color; by Friday Claude asks about both again. The developer has been pasting old transcripts into each new conversation as a stopgap.

The memory tool on the Claude API is intended for saving context across sessions. Claude reads from and writes to a `/memories` directory, so it can record the flooring decision on Monday and read it back on Friday.

One part of the work stays with the developer. Memory is a client-side tool: Anthropic defines it, but the application executes the reads and writes. The developer has to implement the storage backend that holds whatever Claude puts in `/memories`.